A database layer that strips spaces and newlines from the ends of each text block, or discards text blocks holding only blank space, alters a saved Claude API conversation slightly. Thinking blocks replayed after such text still verify. Whitespace at the start or end of a text block and whitespace-only text blocks are both ignored by the prefix check, the part of preserved thinking that compares the conversation before a replayed thinking block with the record in its `signature`.